**`server.registerTool` in MCP TypeScript SDK v2**

`server.registerTool` adds a tool to an `McpServer` in v2 of the Model Context Protocol (MCP) TypeScript SDK. It takes three arguments: the tool's name; a config object with `title`, `description`, an `inputSchema` built with Zod's `z.object({...})`, and `annotations` such as `{ readOnlyHint: true }`; and an async handler whose result has a `content` array of text items. Anthropic's mcp-builder guide for SDK v2 shows this example:

```typescript
server.registerTool(
  "example_greet",
  {
    title: "Greet",
    description: "Greet someone by name",
    inputSchema: z.object({ name: z.string().describe("Who to greet") }),
    annotations: { readOnlyHint: true }
  },
  async ({ name }) => ({ content: [{ type: "text", text: `Hello, ${name}!` }] })
);
```